**Is the Claude Code session recap a paid-plan thing? And can I stop it from appearing?**

It isn't tied to a plan. Session recap, the one-line summary you see on returning to the terminal after a break, is enabled by default on every plan and with every provider.

To stop the automatic ones, run `/config` and switch off **Session recap**. If you're asking because of scripts, there's nothing to disable: the automatic recap doesn't appear in non-interactive mode at all.

Length is bounded either way. Claude Code limits automatic recaps to 400 characters, and the same 400-character cap applies to the summary you request on demand with the `/recap` command.